`human_review_on_with_external_storage` comes back when the developer of a gardening advice chatbot updates a Claude workspace to use the company's Google Cloud Storage bucket. The request contained only the storage setting.

With Enterprise Frontier Safeguards (EFS, in beta), Anthropic Human Review is always off, but an Admin API attach doesn't switch it off on its own. Set `inference_data_privacy.human_review` to type `disabled` in the same request, as in this Python call:

```python
client = anthropic.Anthropic()

client.beta.organization.workspaces.update(
    "wrkspc_01AbCdEfGhJkLmNpQrStUvWx",
    inference_data_privacy={
        "safeguards_storage": {
            "type": "external",
            "external_storage_id": "estrg_01SDCCSbTxrXDpWc1phhtcfK",
        },
        "human_review": {"type": "disabled"},
    },
    betas=["efs-2026-10-01"],
)
```

A different value in `error.details.error_code`, `approval_required`, has a different cause. It means that you need Anthropic's approval to turn Anthropic Human Review off, so get that approval first.